An invoice that a script has just saved to disk has no web address to hand to Claude, whereas a report published on a website does. For the published report, the `document` content block in the Messages API can reference the URL, as long as the platform supports URL sources. The invoice travels in the request itself as encoded data, which is the base64 source kind.